The only cleanup after outages at a pet-sitting marketplace is a calendar reminder reading "undo Claude stuff." A developer is replacing it with a handler that runs when the incident system marks an incident closed, and needs the exact list of things to reverse.

The responder received two temporary changes in Claude Enterprise: a higher cap through the Spend Limits API (Claude Enterprise organizations only) and a place in the incident-responders group. The handler undoes both.

For the cap, restore the spend limit recorded before the raise with `POST /v1/organizations/spend_limits`. If the member had no per-user override beforehand, remove the temporary one with `DELETE /v1/organizations/spend_limits/{spend_limit_id}`. The member then inherits their group, seat-tier or organization default, or is unlimited if no default exists. These writes need an Enterprise Admin API key with `write:spend_limits`.

For access, call `DELETE /v1/organizations/rbac_groups/{rbac_group_id}/members/{user_id}` to take the member out of the group.